Counting tokens ahead of a request to Claude is handled by a dedicated path under the Messages API, and that same path is the one named as applicable for the feature's data handling terms. Those terms are HIPAA eligibility and zero data retention eligibility, the latter restricted for Covered Models. The path is `/v1/messages/count_tokens`, which the Anthropic Python SDK exposes as the method `client.messages.count_tokens`.